**Q: I've run mail servers for years, and we publish SPF and DKIM in DNS. Why didn't MCP server discovery just use TXT records the same way?**

That option was on the table. SEP-2127 (created 2026-01-21), the proposal for MCP Server Cards, considered DNS TXT records for discovery, in the style of DKIM or SPF, and found the approach too restrictive. DNS records are limited to domain-level discovery, so they wouldn't work for Model Context Protocol servers that are path-based or port-based.

The accepted design uses Server Cards, metadata documents served over HTTP that describe a remote server. A card can be hosted at any unreserved URI, with `<streamable-http-url>/server-card` reserved as the recommended location. For domain-level discovery, an AI Catalog at `/.well-known/ai-catalog.json` can link to or embed cards.